**Re-scoring an old artifact misses build variance**

Consider a Claude-powered app where the edited prompt produces an artifact and the eval grades that artifact. Each build can come out differently even with identical inputs. Feeding a previously built artifact back through the scorer samples none of that variation, so a candidate's fresh build would be compared with a frozen one. For hill-climbing on such an eval, the comparison run made without the edit regenerates the artifact and then scores it. Re-running the build, and not just the scorer, is what a no-change control requires here.